# The approval hook in Claude's browser toolset

The browser toolset, a beta class in the Claude Python and TypeScript SDKs, lets Claude operate a web browser through a driver that you supply. Each action Claude can request, such as `navigate` or `left_click`, is a *member* of the toolset. The `confirm` callable is where your code, or a person behind it, decides whether a requested action goes ahead.

When a toolset has a `confirm` callable, the SDK invokes it ahead of every call that is about to run, for any member. A return value of `True` (`true` in TypeScript) lets the call run, and `False` (`false`) refuses it. A toolset built without one asks nothing.

Two members cannot be enabled without the hook. `javascript_exec` and `file_upload` both start disabled, and turning on either one with no `confirm` callable makes the constructor raise a configuration error.

TypeScript has one more case, an explicit `null`:

| `confirm` setting | Constructor, with a gated member enabled | Calls |
| --- | --- | --- |
| A callable | No error from this check | Each is passed to the callable first |
| Omitted | Configuration error | The toolset isn't constructed |
| `null` (TypeScript) | No error from this check | All are refused, for every member |

A toolset with `confirm: null` therefore constructs, yet Claude cannot even navigate with it.

An approval also has a limit in time. It covers the page as the last state report, the toolset's most recent account of the browser's state, showed it. The page can change between that report and the moment the approved call runs, so a person who approves a call has not necessarily seen the page that the call acts on.